**Walking from a person to their companies in insider filings**

An analyst agent that starts with one person can find that person's companies, then the other people at those companies, by joining three tables on `ACCESSION_NUMBER`. Filers, with CIK, name, relationship and title, are in `REPORTINGOWNER.tsv`. Companies are in `SUBMISSION.tsv`, and trades are in `NONDERIV_TRANS.tsv`. These tab-separated files come quarterly, roughly 100 MB unpacked (10 MB zipped) for each of 80-odd quarters, and cover all Forms 3, 4 and 5 from 2006 on. They make up the SEC's insider transactions data sets, which `seed.py` in the Archil EDGAR demo (anthropics/claude-quickstarts) loads first.